Students using a university's Zoom connection checker sometimes need to leave for class before the test is done. The developer who maintains the page wants a Cancel button that ends the test without discarding what has been gathered.

The Zoom plugin in Anthropic's knowledge-work-plugins repository covers this case in its Comprehensive Network Diagnostic Pattern example for the Zoom Probe SDK (`@zoom/probesdk`). The function is `stopEarlyAndCollect()`:

```javascript
export async function stopEarlyAndCollect() {
  const partial = await prober.stopToDiagnose();
  prober.cleanup();
  return partial;
}
```

It takes three steps in order. It awaits `prober.stopToDiagnose()`, which yields a partial result. It then calls `prober.cleanup()`. Finally it returns the partial result to the caller. The `prober` here is the same `Prober` instance that started the diagnostic with `startToDiagnose`. The developer can call this function from the Cancel button and keep the value it returns.